**I made a connector request write that didn't alter anything, and no Activity Feed entry appeared. Bug?**

That's expected. In the Connectors API (in beta for Claude Enterprise, unavailable with HIPAA readiness enabled), a write that changes nothing records no activity, and reads record none either. Writes that do take effect, meaning approving or denying a request or setting or removing a block, are recorded in the organization of the Enterprise Admin API key that made them, with that key shown as an `api_actor`. When a real change seems to be missing, confirm you're looking at the key's organization. Reading the feed requires a key with `read:compliance_activities` or `read:org_audit`.